**Catching #REF! and #DIV/0! errors**

Formula errors such as #REF! and #DIV/0! can be detected in the Excel demo agent of anthropics/claude-agent-sdk-demos with a single script. Given a spreadsheet file, it recomputes every formula through LibreOffice, checks for errors of that kind, and reports the details in JSON format. The script belongs to the xlsx skill, sits in `.claude/skills/xlsx/`, and is named `recalc.py`.